# Troubleshooting: missing projects, stray chats and missing context in Claude

**Symptom: a project is not where you expected.**
The Projects page at claude.ai/projects is split into three tabs. "Your projects" holds the projects you created yourself, "Organization" holds projects that other members shared with your organization, and the third tab is "Shared with you." Check each one. Once you find the project, star it so that it appears among the starred items in the left side panel. On the "Projects" page, click the "..." button in the project's upper right corner and select "Star." Inside an open project, click the star icon in the upper right corner instead.

**Symptom: you started a chat outside the project it belongs to.**
There is no need to begin again. Click the dropdown arrow beside the chat name and choose "Add to project." In the **Move chat** modal, browse or search for the project and click it.

**Symptom: a chat is in the wrong project.**
Open the same dropdown menu within the chat. It can move the chat to a different project or take it out of the project.

**Symptom: one chat in a project lacks details discussed in another.**
Chats in the same project do not share context with each other unless the information has been added to the project knowledge base, the project's collection of uploaded material. If a chat you moved into the project contains something the other chats need, add that information to the knowledge base.